In early 2025, a freelance programmer wanted an AI app to talk to a database tool he had written, and he wondered why the connection worked only through a server running locally. The standard he was using was the Model Context Protocol (MCP), an open standard that connects AI apps to tools and data. Anthropic launched MCP in the November before its Integrations announcement of May 1, 2025.

His limit came from how MCP was supported at that stage. Until Integrations arrived, support for MCP was limited to Claude Desktop, and it worked through local servers. The May 1, 2025 announcement changed this by introducing Integrations, which allow Claude to work with remote MCP servers across the web and desktop apps.